**Counting a Managed Agents session's tokens from traces**

How many tokens did a Claude Managed Agents session use? Turn spans can't answer, since they carry no usage data, and that absence is what keeps a trace-wide sum from double counting. The numbers live one level down, in `gen_ai.usage.*` on each `anthropic.model_request` span, of which there is one per model call in a turn. Sum them for the session, and add `anthropic.session.outcome_evaluation` spans if you use outcomes. These beta spans come from the Claude API through a telemetry destination. They aren't suitable for billing, which belongs to the Usage and Cost API.